**My Zoom Linux bot is getting raw audio. It's plain 16-bit PCM, usually 32 kHz, isn't it? And how do I confirm that in code?**

Yes. The Zoom Meeting SDK Linux reference in the partner-built Zoom plugin (anthropics/knowledge-work-plugins) describes the audio as uncompressed PCM, 16-bit and little-endian, with 32000 Hz as the typical sample rate and either 1 channel (mono) or 2 (stereo).

Because 32000 Hz is only typical and the channel count has two possibilities, read the actual values from the `AudioRawData` class. `GetSampleRate()` returns the rate in Hz, `GetChannelNum()` returns the number of channels, and `GetBufferLen()` returns the buffer length in bytes; each of those is a `uint32_t`. The audio buffer itself comes from `GetBuffer()`, which returns `char*`.